Grace administers the AWS account for a regional newspaper. A developer asks her to let a new Python agent keep its conversation transcripts in a bucket, and his draft policy grants every S3 permission. She wants the exact list.

The agent uses the S3 reference adapter for `SessionStore`, the transcript storage protocol in the Claude Agent SDK for Python. That adapter requires four IAM actions on the bucket/prefix where transcripts are stored:

- `s3:PutObject`
- `s3:GetObject`
- `s3:ListBucket`
- `s3:DeleteObject`

The set matches the adapter's work: `append()` writes a new JSONL part file, `load()` lists and reads the parts, and `delete()` removes all parts of a session. Granting delete permission doesn't start any cleanup, since `delete()` runs only when `delete_session_via_store()` is invoked. Grace should also know that the adapter is reference code that the developer copies into the project.